**What keeps running after local servers are shut off**

Mei, a security engineer, wants to stop locally launched tool servers across her company's third-party deployment of Claude Desktop and needs to know exactly what her change reaches.

She sets `isLocalDevMcpEnabled` ("Allow local MCP servers") to `false`:

```json
{
  "isLocalDevMcpEnabled": false
}
```

In third-party deployments this stops plugins' bundles and plugins' local MCP servers. In Code, it also stops local servers that users and projects configure. Hooks, language servers and org-plugins servers continue to run. Anything that a stopped server would have checked may now pass, so Mei reviews what depended on those checks.

Delivery matters too. When `false` comes through MDM (device management), local `managedMcpServers` entries are limited to the MDM profile's own. Claude Code managed settings usually win without `parentSettingsBehavior: merge`.